**Weighing carry against implied volatility**

Dividing a currency pair's annualized carry by its at-the-money (ATM) implied volatility gives a single number that sets the carry against the volatility risk of the trade. Annualized carry is the numerator and ATM implied vol is the denominator. The LSEG Financial Analytics Plugin, in the anthropics/financial-services repository, calls this figure the carry-to-vol ratio, and its `/analyze-fx-carry` command instructs Claude to compute it.